A retired teacher chairs a neighborhood committee and wants Claude to summarize the meeting minutes. So far she has opened each document, selected all the text and pasted it into the chat, which takes a long time.

Claude lets her attach the document itself. The upload takes four steps:

1. Click the "+" button, which sits in the lower left corner of the chat box.
2. In the menu that appears, select "Add files or photos".
3. Choose the minutes from the files on her device.
4. Click "Open", which attaches them to the chat.

Once the minutes are attached, she types her request for a summary in the chat box.